Priya handles IT operations at a logistics firm and wants one screen showing which recurring jobs the team's Slack assistant has lined up, what it has stored in memory, and which outside calls it has made. She holds the built-in Admin role in her Claude organization, and the page she was told about won't open for her.

The assistant is Claude Tag, Claude working in Slack channels with its own accounts in the team's tools. The page she wants is the Activity page, found under Claude Tag in Organization settings. It is the organization-wide view of scheduled work, memory files, and an hourly export of the network calls Claude Tag made through Agent Proxy. It opens for Owners and not for the built-in Admin role, so Priya needs an Owner of her Claude organization to open it.